`Bash(git push *)` is a Claude Code hook `if` pattern that specifies more than the command name, and such patterns behave differently around shell expansion. (The `if` field filters a hook handler by tool name and arguments.) When the Bash command contains `$()`, backticks or `$VAR`, the hook runs anyway. As a result, this handler filter fires on `echo $(date)`, a command with no `git push` in it, whereas the shorter `Bash(git *)` pattern does not fire on that command.

```json
"if": "Bash(git push *)"
```